**Q: A colleague wrote "summary indexed documents" on our Claude design doc. Is that a replacement for RAG?**

No, it is a form of RAG (retrieval-augmented generation), just a more advanced one. The technique is meant for exploring a large collection of documents, for example a corpus of contracts or case files that a legal team wants to query. Claude writes a short summary of each document, and retrieval is ranked from those summaries. Compared with traditional RAG methods, this gives you a more efficient way to rank documents for retrieval, and it consumes less context. Your colleague is probably suggesting it because basic RAG might fall short when documents are large or when retrieval has to be precise.